### The shape of `policyHelper`

`policyHelper`, the Claude Code managed setting that runs an executable to compute managed settings, is an object with three fields: `path`, `timeoutMs`, and `refreshIntervalMs`. It is unset by default, which means no helper runs. This managed-settings.json example gives the helper a 5-second timeout and re-runs it every five minutes:

```json
{
  "policyHelper": {
    "path": "/usr/local/bin/claude-policy",
    "timeoutMs": 5000,
    "refreshIntervalMs": 300000
  }
}
```

To switch a helper off, remove the key from the managed source that sets it.